The prompt cache in Claude Code determines the price of re-reading old context: discounted while the cache is warm, full price once it expires. Its lifetime depends on how you pay. On a subscription it lasts about an hour. On an API key, a cloud provider, or usage credits it lasts five minutes. Subagents, the helpers Claude delegates work to, get five minutes unless you change it.